**My Claude agent takes ages per task and I can't tell where the seconds go. Is there a way to break it down?**

Model the task with this approximation:

```
TTLT ≈ calls × TTFT + output tokens ÷ OTPS + additional client- or server-side latency
```

TTLT, time to last token, is the total seconds per task. The first term is TTFT (time to first token, the wait before a model call starts responding) multiplied by how many calls the agent makes. The second is the time spent writing every output token, with OTPS meaning output tokens per second. The third covers everything outside the model, such as tool lookups or network hops.

You lower TTLT by improving any of these variables: fewer calls, a shorter wait per call, fewer or faster output tokens, or less time outside the model.